**`index` and `id`: the two keys accumulator helpers track**

`index` identifies the content block a preview fragment extends, and `id` identifies the event it belongs to. C# and Go spell them `Index` and `ID`. For event deltas in Claude Managed Agents (beta), which stream response text live, every SDK's accumulator helper handles the `index` bookkeeping. Keying the preview by event `id` is narrower: only the Go, Java, Ruby, and C# helpers do it. The Python, TypeScript, and PHP helpers leave it to the caller.